**`list_whiteboards` and `get_a_whiteboard`**

`list_whiteboards` and `get_a_whiteboard` are two tools on Zoom Whiteboard MCP, Zoom's MCP (Model Context Protocol) server for whiteboards. The first lists the whiteboards accessible to the current user or admin context. The second retrieves a whiteboard by its `whiteboard_id`. In the Zoom plugin, a partner-built Claude plugin in Anthropic's knowledge-work-plugins repository, the Whiteboard MCP guide marks these two as the tools covered by its read workflow.